**Q: I'm setting up my second plugin from claude-for-legal. Do I have to describe my company again in the commercial-legal interview?**

Not if a shared company profile is already saved. Anthropic's claude-for-legal plugins share one file:

```
~/.claude/plugins/config/claude-for-legal/company-profile.md
```

The commercial-legal cold-start-interview skill looks for it. If it exists, the skill reads it and shows a one-line confirmation of your name, practice setting, company, industry and jurisdictions. Once you confirm, it skips the company questions and goes to the plugin-specific ones. You can say "update" to change the shared profile instead.

If the file doesn't exist, the skill asks the company questions and writes the profile following `references/company-profile-template.md`, so that the other legal plugins can read it and skip those questions.